In Windows CMD (Command Prompt), `dir` checks for the Claude Code native install:

```batch
dir "%USERPROFILE%\.local\bin\claude.exe"
```

A listing for `claude.exe` means the program is there, so check PATH next. Either `File Not Found` or `The system cannot find the path specified.` means there is no native install. Install Claude Code in that case if you haven't installed it another way, such as with npm or WinGet. If you have, check for conflicting installations instead.